On a stream, `input_transformations` (the Claude Messages API's list of dropped or mismatched thinking blocks, beta header `thinking-binding-controls-2026-08-01`) is a property of the `message` object in the `message_start` event. A second copy comes in the final `message_delta` in one case only: a server-side model fallback took place mid-stream. In Python, with each event parsed into a dict:

```python
if event["type"] == "message_start":
    report = event["message"].get("input_transformations")
```